Bad sensors have reached an automotive customer, and the night supervisor needs to know exactly when the notice is due. A colleague thinks it is "probably two days," but nobody has seen the contract.

The `ncr-writeup` skill in Anthropic's Claude for Manufacturing plugin handles both parts of her problem. It records `notification_deadline` as a timestamp with its time zone, computed from `found_at` plus the contractual window, and puts it at the top of the draft notice for the escape (a nonconforming part that reached a customer). Where the contractual window is not known, the skill tells Claude to say so, not to guess one, and to ask where the customer's terms are recorded. Its reason is that "an invented 48 hours that is really 24 is worse than an open question." The colleague's two days would not be entered as the window.